**Zoom Virtual Agent (ZVA) granular scopes**

Zoom Virtual Agent, abbreviated ZVA, has its own entry in the granular OAuth scopes reference of the partner-built Zoom plugin's oauth skill (anthropics/knowledge-work-plugins). Its endpoints fall into two groups, Knowledge Management and Report. Every scope carries the prefix `zva:`, as in `zva:read:km_article` or `zva:read:list_engagements:admin`, and no ZVA scope is listed with a `:master` variant.